Every night, a bicycle repair chain's diagnostic assistant copies the day's conversations into a spreadsheet, because its developer assumes that the records vanish once a job finishes. A month later he notices that old sessions still hold their full history.

That is how Claude Managed Agents (beta, header `managed-agents-2026-04-01`) works. Sessions are stateful resources, and their transcripts persist until you delete them. Finishing the work does not remove a transcript, so the nightly copy isn't needed to keep the history, and clearing out old repair jobs means deleting them deliberately.

The related data-retention status is also worth knowing: Managed Agents is not eligible for zero data retention (ZDR). The one exception is self-hosted Managed Agents under Legacy ZDR.